Communication between an iOS app's store and the Zoom Video SDK runs in both directions in the architecture that the partner-built Zoom plugin for Claude recommends. On the outbound side, the Session Store / Coordinator, which sits behind the SwiftUI or UIKit interface, calls the SDK. On the inbound side, what the SDK emits returns to that same store, so the two form a loop. The plugin's iOS architecture page labels this returning element "SDK Delegate Callbacks".